Taking a risk flag off a session in self-hosted Claude Managed Agents is irreversible and applies to everyone in the workspace, unless a later review by risk detection flags that session again. The control for it is **Dismiss session**. A `developer` or `user` who believes that a flag should go needs to involve someone with the `admin` role, the only role that is allowed to dismiss.